Marco handles technology for a regional insurance broker. His company uses Zoom for its phone lines and customer support desk, and he assumes a Zoom coding aid will only know about video calls. He asks whether it can help with the support desk too.

It can. The Zoom Plugin for Claude, found at `partner-built/zoom-plugin` in anthropics/knowledge-work-plugins, counts building focused Zoom implementations among its primary capabilities, and it names six areas: meetings, bots, chat, phone, contact center and virtual agent workflows. Marco's phone lines and support desk fall under phone and contact center. To begin, he can use the default routing skill, `skills/start/SKILL.md`, offered as the `/start` slash workflow, which takes a Zoom app idea and routes it to the right product and build path.